**Tracing background tasks: parent, run and type**

Three questions about a background task got direct answers in the TypeScript Claude Agent SDK. Which run of a resumed task an event belongs to was answered in release 0.3.292 by `run_id` on background task events and `origin.runId` on task notifications. Which subagent task launched it was answered in that release by `parent_task_id`, on `task_started` events and `background_tasks_changed` entries. What type of subagent it is could be read, from release 0.3.293, in the optional `subagent_type` on `background_tasks_changed` task entries.